**My agent reads repositories written by strangers. With `limited` networking on, can files still leak out of the sandbox, and how do I cut that risk?**

They can. In a Claude Managed Agents (beta) cloud environment, the sandbox may send any request to an allowed host, uploads included. A prompt injection, meaning instructions planted in untrusted input such as repository files, fetched web content, or third-party tool output, could use such a host to copy files out.

Two measures reduce the risk:

1. Set the `bash` tool's permission policy to `always_ask` or `auto`. The agent toolset's default, `always_allow`, runs commands without approval.
2. If the environment doesn't specify `packages`, keep `allow_package_managers` at `false`, since it opens public registries and code hosts. Put only the hosts your agent needs in `allowed_hosts`.